`PROJECT_NAME`, `DEFAULT_MODEL`, `AWS_PROFILE` and `AWS_REGION` have built-in defaults in Anthropic's archived Long-Horizon Coding Agent Demo. `PROJECT_NAME`, which picks the build plan, is `canopy`. `DEFAULT_MODEL`, a Bedrock model ID, is `us.anthropic.claude-opus-4-6-v1`. `AWS_PROFILE`, the AWS CLI profile, is `default`, and `AWS_REGION` is `us-east-1`. `GITHUB_REPO` differs from these: the target repository, written as owner/repo, is set in `Makefile.local`.